The founder of a logistics software company is behind on his roadmap and is thinking of asking his developers for evenings and weekends. He wonders whether longer days are the real lever on output.

Anthropic's Boris Cherny, creator of Claude Code, took the opposite position in his Office Hours conversation with Niklas Gustavsson, Spotify's Chief Architect and VP of Engineering. He said that in engineering "productivity is always about investing in infrastructure. It's not about working more hours, it's about just making the infrastructure better and better."

Cherny made the point while discussing quality. His example of such infrastructure was automated quality practice, written into a skill, a CLAUDE.md file or a set of instructions that Claude can follow. By his argument, the founder should look at what his team can automate and improve before he looks at its working hours.